**Which `user.tool_confirmation` counts as the decision (Managed Agents, Python)**

`user.tool_confirmation` allows or denies a paused tool call in a Claude Managed Agents session (beta namespace), but it is binding only once `processed_at` is set. Without that value it is merely queued, the server can still drop it, and a client should ignore it. The reference loop (Python 3.11+, `anthropic` 2.19.0+) keeps the first processed one, whoever sent it. A script holding an API key, a Claude API access token or a self-hosted worker's cloud credentials could approve its own call, so keep those out of its reach.

```python
if event.processed_at:
    seen.add(event.id)
elif event.type == "user.tool_confirmation":
    return
...
states.setdefault(event.tool_use_id, event.result)
```